A wrong path in the connector URL of a Claude Enterprise MCP tunnel can surface as a `404`. For a `421` or a redirect, turn to the proxy error cases. These outcomes belong to the routing step, where the proxy passes the request to your MCP server. At that step the proxy's log holds a proxy error or else a line carrying the server's status, labeled `request completed`.